Elena took over a C# prototype that a former colleague started in March 2026. His handover note mentions a second kind of client for Amazon Bedrock that she should try, but she cannot find it in the installed library, which is at version 0.1.0.

The note refers to the Bedrock Mantle client. The Anthropic C# SDK's Anthropic.Bedrock package introduced that client in version 0.2.0, released on 2026-04-07, so version 0.1.0 from 2026-03-16 is too old to contain it. A second date also matters to her. Version 0.4.0, released on 2026-04-14, made the Mantle client use an auth header, meaning a request header for authentication. Versions 0.2.0 and 0.3.0 include the Mantle client but predate that change. Elena should upgrade Anthropic.Bedrock to 0.4.0 or later to get the Mantle client with the auth header.